**I want raw audio tied to a particular participant in the Zoom Video SDK for Windows. My understanding is that only the "one-way" callback comes with a user. Have I got that right?**

Yes. Of the three raw audio callbacks on `IZoomVideoSDKDelegate`, the SDK's C++ callback interface, only `onOneWayAudioRawDataReceived` has an `IZoomVideoSDKUser* pUser` parameter. `onMixedAudioRawDataReceived` and `onSharedAudioRawDataReceived` receive just the `AudioRawData* data_` pointer. The Windows API reference in the partner-built Zoom plugin (Anthropic's knowledge-work-plugins repository) describes `AudioRawData` as an object whose `GetBuffer()` returns a PCM 16-bit buffer, and it declares the three callbacks this way:

```cpp
virtual void onMixedAudioRawDataReceived(AudioRawData* data_) = 0;
virtual void onOneWayAudioRawDataReceived(AudioRawData* data_,
                                         IZoomVideoSDKUser* pUser) = 0;
virtual void onSharedAudioRawDataReceived(AudioRawData* data_) = 0;
```